Deep analysis, Step 3 of Single-system mode in the `modernize-assess` command (code-modernization plugin for Claude Code), runs three subagents in parallel: two `legacy-analyst` agents and one `security-auditor`. Claude waits for all three and then synthesizes their results. The first `legacy-analyst` maps the system's 5–12 major functional domains, the files in each and their dependencies. It returns a markdown table and a Mermaid `graph TD` clustered with `subgraph` and held to at most about 40 edges, cites repo-relative paths, and flags dangling references.